**How can I tell whether the folder blocking my memory store is stale or still in use? The worker logged `something already exists at the memory store's path`.**

Check whether any worker is still running a session that uses that path. On a Claude Managed Agents (beta) self-hosted worker, this log line has two causes: another session on the same filesystem is using the path, or an earlier session's worker was killed before teardown and left its directory behind.

If a worker does still run such a session, leave the directory alone. That worker removes it when it finishes with the session. If no worker does, the directory is a leftover, and you should remove the one that the log line names. Any edits inside it that had not synced to the store are lost.